**What does a thinking block look like on the wire when streaming from the Claude API? My saved blocks keep losing their signature.**

The block opens with an empty `thinking` string. Text follows in `thinking_delta` events, then exactly one `signature_delta` arrives before the block closes. With `display: "summarized"`:

```sse
event: content_block_delta
data: {"type":"content_block_delta","index":0,"delta":{"type":"thinking_delta","thinking":"Compare both orders, then add tax."}}

event: content_block_delta
data: {"type":"content_block_delta","index":0,"delta":{"type":"signature_delta","signature":"EqQBCgIYAhIM1gbcDa9GJwZA2b..."}}

event: content_block_stop
data: {"type":"content_block_stop","index":0}
```

A handler that collects only `thinking_delta` never stores the signature, the encrypted full thinking that the API uses to verify the block and restore the reasoning later. Build the final message with the SDK's helper, so that each block keeps its signature.